**Q: A teammate used "Send to …" on a Claude artifact to push an export into another app. Will the activity log show me the file name and confirm that the app picked it up?**

It shows neither. The Claude Compliance API activity `claude_artifact_sent_to_partner`, listed by `GET /v1/compliance/activities`, records that a file exported from the artifact was made available over a temporary link for the chosen partner to fetch. A partner is a third-party application listed in Claude's connector directory. Each send produces one activity in the artifact owner's organization, with the sending member as the actor, regardless of whether the partner retrieved the file. The partner's own import falls outside the record, and the file's name and contents are not recorded.